**The `wait` call and `timeout_seconds` (async tools, Claude Messages API)**

`wait` is the tool that Claude calls when it has nothing else to do or say until an async result arrives. The call looks like a call to any tool that your application runs: the response has a `stop_reason` of `tool_use` and a `tool_use` block.

```json
{ "type": "tool_use", "id": "toolu_02", "name": "wait", "input": { "timeout_seconds": 120 } }
```

The `timeout_seconds` input is optional. Claude sets it to limit this one wait, and the API doesn't act on it.